Elena maintains a Model Context Protocol (MCP) server with a charting tool that shows its own view. Long chart jobs called from a claude.ai chat fail whenever her server tries to hand back a job handle instead of output. The cause is how MCP tasks, long calls answered with a task the server keeps running, combine with MCP Apps.

When a tool's `tools/list` entry names an MCP App view to all clients, calls from a claude.ai chat's main conversation omit the `io.modelcontextprotocol/tasks` extension from the client capabilities. Answering a request that lacks the extension with a task produces the tool error `Unsupported result type 'task' for tools/call`. For those calls, Elena's server has to finish the work first and return the tool's output directly in the `tools/call` response.